**Separating organization Plugins from personal ones**

Plugins in a Claude Enterprise organization sit either in a marketplace the organization owns or in a single member's personal marketplace. The Plugins API marks the first case with the type `organization` and the second with the type `user`, adding the member's `user_id`. Both forms appear in the Plugin object's `owner` field. Claude Console organizations cannot call this API, and neither can organizations with HIPAA readiness enabled.

```json
"owner": {
  "type": "user",
  "user_id": "user_01WxYzAbCdEfGhJkMnPqRsTu"
}
```